A service account may have no explicit default-workspace membership. In that case, a Claude API request for the account's workspaces opens its first page with an implicit membership, placed ahead of any other entry. You can recognize this entry by its `implicit` field, which is set to `true`. The behavior is part of the List Workspaces For Service Account endpoint, reached at `GET /v1/organizations/service_accounts/{service_account_id}/workspaces`.